**Q: How do I hook up something like Slack so I can use it by voice, and will Claude start using it without checking with me?**

You connect a new tool in Settings > Connectors, which is available on the Claude mobile, desktop and web apps. Claude does not use a connected tool unprompted by your approval: Anthropic states that in voice mode, Claude will ask for permission before using one of your connected tools. Voice mode gained access to connected tools such as Gmail and Slack in Anthropic's July 23, 2026 update. The Free plan includes one connected tool in voice mode, while paid plans can access all of them.